Twice now, a nightly job has overwritten a release zip on the file server that Noor's data team uses, and she wants Claude Code to install only the exact build of their plugin that she tested.

For plugins listed with an `archive` plugin source, which installs from a zip at an `https://` URL, the `sha256` field does this. It holds the archive's digest as 64 hex characters, in uppercase or lowercase. When it is set, Claude Code refuses a download that doesn't match. Noor's entry in the marketplace's `marketplace.json` takes this shape:

```json
{
  "name": "formatter",
  "source": {
    "source": "archive",
    "url": "https://artifacts.example.com/formatter-2.0.0.zip",
    "sha256": "6bfa50e3d2e00c052b46abe51fff89346ac803e45771f76dcf6df1ab74cca5e1"
  }
}
```

She substitutes her own URL and the digest of the tested zip. A deliberately new build needs its new digest in the entry, since the old one would no longer match.